A museum's cataloguing assistant has been carrying weeks of old messages. The developer kept them because a high-resolution scan was unfinished when an earlier summary was made, and now wants to know when they can finally go.

On the Claude Messages API, the scan is an async tool, and summaries arrive in `compaction` blocks from threshold compaction (`compact_20260112`). The chance to trim comes with a later `compaction` block that meets two conditions: it has a summary, so its `content` isn't `null`, and no call was running at it, so no call's latest result before it has `status: "running"`. Then all messages before that later block can be dropped.

Dropping them also undoes any `tool_addition` or `tool_removal` block among them, so check which tools are available afterwards. Requests that send `thread` have further limits to check.